A finance analyst trying the assistant-ui × Claude Managed Agents quickstart refreshes her browser while a shell command is waiting for permission. The Allow and Deny buttons come back, and she asks the developer beside her why.

The approval gate is a stopped session, not a flag held by a component. When a tool such as bash needs approval, the Managed Agents session emits a `session.status_idle` event and waits. That event carries:

```
stop_reason: { type: "requires_action", event_ids: [...] }
```

The quickstart's reducer, the function that turns session events into chat messages, reads this event and stamps `approval: { id }` onto the tool part. The buttons render from that stamp. Since the pending request is stored in the session's event log, reloading the page with the gate open rebuilds the same gate.